**Toasts and status lines from mods in the Claude Code VS Code extension**

Toasts and status lines that Claude Code mods raise share one stack in the VS Code extension's chat panel. The stack sits directly above the prompt box and holds one status line per mod. When the panel is narrow, meaning under 800 pixels, the mods' panes join the same stack. It is hidden while a permission request or a dialog shows. The panel cuts a status line at 200 characters or two rows, and it cuts a toast, such as one from `$.ui.toast('Your message')`, at 500 characters.